**Sizing what will make a company grow**

Three to five key drivers of growth, each with a specific opportunity size attached, are what an initiation report must present somewhere in pages 18-30, its Financial Analysis pages. The write-up also needs a timeline, milestones and supporting data drawn from the model, and its length is set at 800 to 1,200 words. This requirement is titled Growth Drivers. It comes from the Task 5 (Report Assembly) reference of the initiating-coverage skill, which Anthropic publishes in the equity-research vertical plugin of its anthropics/financial-services repository on GitHub.